Rafael builds internal tools for a film production company and is defining types for the ways Claude can take part in a Slack channel. He wonders whether each option has extra fields that his types must model.

The options are reply modes. The `anthropic_beta_claude_tag_slack_workspaces` data source of the Anthropic Terraform provider, which is in public beta, describes four under the read-only `items.settings.reply_mode`: `always_awake`, `automatic`, `mention_only` and `thread`. Each is a nested attribute, and the nested schema of each lists no attributes of its own, so he has four names and no inner fields.

He will not see a mode filled in through this data source, because only a channel stores a reply mode and no settings level passes one on. `reply_mode` is therefore always null on a workspace.